A freelance developer named Tomás built a Zoom chat bot that takes lunch orders for a catering company through a series of cards with buttons. One morning a single click produced two identical orders, although the customer insists she pressed the button once.

A known pitfall could explain it. The Zoom plugin, a partner-built Claude plugin in Anthropic's knowledge-work-plugins GitHub repository, has a team-chat skill covering multi-step workflows on the Zoom Chatbot API. It warns that webhooks, the event notifications delivered to the bot's backend, can be delivered more than once. Its advice is to "de-dupe by event ID if available."

Tomás therefore changes his handler. When an incoming webhook carries an event ID, he checks it against the IDs already handled and skips any repeat. The advice is conditional, since it applies only when an event ID is available.